The API key supplied as `secret_value` in an `environment_variable` vault credential should carry only the permissions the agent needs. In Claude Managed Agents (beta), the agent never sees this value, since a placeholder is swapped for it at egress, yet it can still do anything the key allows. A key granted more than the task requires raises the potential damage if the agent behaves unexpectedly.